**`"allow"` in a `toolPolicy`**

`"allow"` is a `toolPolicy` value for a `managedMcpServers` entry in Claude Desktop on 3P (third-party deployments). In tasks, a tool set to it runs without an approval prompt. One exception concerns built-in servers: some of their irreversible actions need an `"allow"` under the tool's exact name. The value also doesn't pre-approve a tool in local Code sessions or in Code sessions on an SSH host, where the user can still see a prompt. The tool name below is a placeholder.

```json
"toolPolicy": { "example_tool": "allow" }
```